The billing basis of a cost comparison is the accounting used to price tokens, and an eval harness's own token ledger can differ from Claude API billing. In a measured migration, the ledger showed a -43% cost change versus the old-model baseline. Re-pricing both arms (the two configurations compared) the way the API bills cached tokens, with exact token counts from the cache breakpoints, gave about -40%. The arms compare like-for-like under either method when both share one basis.